**I cleaned the beta headers out of our service, and now every Claude API call that sends `output_format` returns a 400. What did I break?**

You removed the header that this field depends on. The API's `output_format` field comes from the structured outputs beta, and it is deprecated. The API accepts it only when the request includes the `structured-outputs-2025-11-13` beta header, and it answers with a 400 error when the header is missing.

There are two ways out. The better one is to move your JSON schema from `output_format` to `output_config.format`, which works with no beta header at all. If you can't change the request body yet, put the `structured-outputs-2025-11-13` header back and keep using the deprecated field for now.